**An escalation ladder for Claude workloads that fall short on quality**

Claude Platform exposes three choices on every request: the model, the effort level and the architecture. Together they can place a workload at almost any point on the cost-to-intelligence frontier. Free wins such as prompt caching bring a workload closer to that frontier by reducing cost at equal quality. Gaining quality means moving along it with a tradeoff lever, and the rungs below go from simplest to most involved.

**Rung 1: effort.** If quality slipped after effort was lowered, put it back. The same dial works in reverse: when quality is fine and cost is too high, try lower effort on the current model before switching models.

**Rung 2: the next tier.** When effort was never reduced and results still disappoint, try the next model up at its default effort, for example Claude Opus 5.5 in place of Claude Sonnet 5.5.

**Rung 3: a second model.** Anthropic measured two arrangements, each for a specific symptom.

- An *advisor* fits a lower-cost model that does well except on hard decisions. The advisor contributes nothing unless the working model consults it. Before committing, find out what the advisor's model costs when run alone at low effort, and measure how often it is consulted.
- An *orchestrator* fits work that exceeds one context window. It splits the job and passes the pieces to lower-cost models.

Multimodel levers are narrower than caching, which was usually the largest lever in Anthropic's measurements. Turn caching on and trim unneeded tokens before climbing any rung, since both are free on any model.